"I can't reach…" is a reply Claude may give in a Slack thread under Claude Tag when it is asked to use a connected tool. One cause is timing: a thread that already existed isn't told about a connector added after the thread started. The connector does work in that thread, provided the request names the service. An admin testing a new connector can either ask Claude to use the service by name or run the test in a fresh thread.